**Q: Before I roll out the claude-for-legal vendor AI review to my team, what's outside its scope?**

The `vendor-ai-review` skill in Anthropic's claude-for-legal repository names three things it does not do.

- **DPA review.** It does not review the agreement's DPA provisions, which govern data protection. For those it points to `/privacy-legal:dpa-review`, if that plugin is installed.
- **Decisions beyond the fallbacks.** It does not decide whether to accept terms outside your configured fallback positions. It routes them per the escalation table in `~/.claude/plugins/config/claude-for-legal/ai-governance-legal/CLAUDE.md`.
- **Security assessment.** It does not evaluate vendor security posture beyond what is in the agreement, which the skill calls "a security team function."